A rule in Claude Tag (Claude's second-generation Slack app) is the set of match conditions that Agent Proxy checks against each outbound request. Agent Proxy is the network layer that injects credentials into Claude's requests at the network boundary, outside the sandbox. Every credential has a rule, and that rule decides which requests the credential can be attached to.